`CreateIssueSchema` is the Zod schema for new issues in the build plan for Canopy, a JIRA-like app in Anthropic's archived `riv2025-long-horizon-coding-agent-demo` repository. It requires a UUID `projectId`, a `type` and a `summary` of 1 to 255 characters. `priority` defaults to 'Medium', while `labels` and `components` default to empty arrays. The remaining fields are optional.

```typescript
export const CreateIssueSchema = z.object({
  projectId: z.string().uuid(),
  type: IssueType,
  summary: z.string().min(1).max(255),
  description: z.string().optional(),
  priority: Priority.default('Medium'),
  assigneeId: z.string().uuid().optional(),
  epicId: z.string().uuid().optional(),
  parentId: z.string().uuid().optional(),
  sprintId: z.string().uuid().optional(),
  storyPoints: z.number().min(0.5).max(100).optional(),
  labels: z.array(z.string()).default([]),
  components: z.array(z.string()).default([]),
  dueDate: z.string().datetime().optional(),
  timeEstimate: z.number().int().min(0).optional(),
});
```